**Q: Is there any way to use Claude from my watch, or do I always have to pull out my phone?**

Yes, if the watch is an Apple Watch. Anthropic announced that Claude is available on Apple Watch, which lets you talk with Claude from your wrist. The product is called Claude for Apple Watch, and Anthropic's changelog files it as a voice feature on the mobile surface. Your iPhone still has a part to play: getting started involves updating the Claude app on the iPhone and then opening Claude on the watch while the phone is nearby. Anthropic lists it as available on all plans, though some organizations can't use it and Enterprise had it off by default at launch.